**Q: Am I right that Novasol's Claude plugin only has properties in two or three countries?**

No, the stated coverage is wider than that. According to its listing in the Claude marketplace, the Novasol plugin searches across 18 European countries, and the inventory is described as thousands of bookable holiday properties. Both figures are the listing's own claims. The listing also says that the search happens "all within a conversation", meaning that a traveler asks Claude for holiday homes in chat and sees the matches there. One qualification applies to the word "bookable": it describes the properties, while the plugin itself handles self-catering holiday rental search only and performs no booking or payment action.